While logging everything his inventory agent returns at startup, Kenji notices an unfamiliar map whose possible values include `"parked"` and `"malformed"`. He starts drafting a handler for it and wonders whether he should also be filling in a matching field on the request.

Neither is needed. In the TypeScript Agent SDK, the optional `sdk_mcp_manifests_parked` field of `SDKControlInitializeResponse` (the return type of `initializationResult()`) maps string keys to one of five values: `"parked"`, `"already_connected"`, `"protocol_version_mismatch"`, `"malformed"` or `"not_honoured"`. It and the `initialize` request's `sdkMcpServerManifests` field exist for SDK MCP servers, the in-process servers created with `createSdkMcpServer()`.

An application doesn't set or read either field. Kenji keeps creating his servers with `createSdkMcpServer()` and deletes the draft handler.